**Worked example: a pipeline question against Zoho CRM**

Suppose an owner whose only connected CRM is Zoho asks Claude about deals and leads. The guidance in crm-of-record.md, a shared file in Anthropic's Small Business plugin, shapes each step the skill should take.

The skill begins with `getOrganization`, which returns the company name, because the organization has to be verified before any record feeds an answer. Had the name differed from the owner's business, the skill would stop and say so rather than report another company's pipeline. In this case it matches.

Zoho offers two ways to search: `searchRecords` for free text and `executeCOQLQuery` for anything selective. The second runs COQL, Zoho's query language. A first attempt might look like this:

```
select Deal_Name, Amount from Deals limit 12
```

That query fails with `SYNTAX_ERROR: missing clause`. Every COQL query needs a `where`, so the skill should add a permissive one rather than assume the query is malformed:

```
select Deal_Name, Amount from Deals where Amount > 0 limit 12
```

For leads, `where Lead_Status != 'Not Qualified'` serves the same purpose. The deal fields that the mapping lists for Zoho are `Deal_Name`, `Stage`, `Amount` and `Closing_Date`. A deal's company is in `Account_Name`, which is a lookup, so the skill reads its `.name`.

Next the owner asks which leads to call first. The skill finds `Last_Activity_Time` populated on every deal and null on every open lead, a pattern that the file warns about. With that field empty, the recency and engagement scores have nothing to rank on. The skill should tell the owner that those signals are empty, decline to present the list order as a ranking, and lean on the mailbox cross-check.